**New to Bedrock. Claude Code says my model is unavailable and the request failed. How do I get my session going again?**

Switch the current session to a model your account is allowed to use:

1. Run `/model` in Claude Code.
2. Highlight a model your Amazon Bedrock account can use.
3. Press `s` to switch this session to it.

You need this manual step when Claude Code didn't switch for you, which happens without a fallback model chain in cases such as a pinned model or a version you chose with `--model`. The error text may not mention the model: Claude Code displays a `403` response as "AWS authentication failed".